An open-source maintainer's Model Context Protocol (MCP) client already runs model generations for servers. A contributor has added the ability for the model to call tools during those generations, and another asks about pulling server context into prompts. The maintainer needs the exact way to advertise each ability.

Both are sub-capabilities of Sampling, declared inside `_meta.io.modelcontextprotocol/clientCapabilities` on each request in protocol version `2026-07-28`. Tool use support looks like this:

```json
{
  "_meta": {
    "io.modelcontextprotocol/clientCapabilities": {
      "sampling": {
        "tools": {}
      }
    }
  }
}
```

Context inclusion support, which is deprecated, uses the `context` key:

```json
{
  "_meta": {
    "io.modelcontextprotocol/clientCapabilities": {
      "sampling": {
        "context": {}
      }
    }
  }
}
```

Sampling as a whole is also deprecated as of that version, and existing implementations SHOULD migrate to direct LLM provider APIs.